# How to Collect Scopes for an App That Sets Up Zoom Events

This procedure follows the granular scopes reference in the oauth skill of the Zoom plugin (repository anthropics/knowledge-work-plugins), which matches Zoom API endpoints to OAuth scopes. Every scope below is shown in its base form, and each one also has a variant ending in `:admin`.

1. **Handle the event itself.** Creating an event calls for `zoom_events:write:event`, which is also the scope for the Event actions endpoint. Add `zoom_events:update:event` to edit an event and `zoom_events:delete:event` to remove one. For reading, `zoom_events:read:event` gets one event and `zoom_events:read:list_events` lists events.

2. **Manage co-editors.** A single endpoint both adds and removes event co-editors, under `zoom_events:write:coeditor`. Listing them takes `zoom_events:read:list_coeditors`.

3. **Set up event access links.** Use `zoom_events:write:access_links` to create a link, `zoom_events:update:access_links` to update event access, and `zoom_events:delete:access_links` to delete a link. Getting a link uses `zoom_events:read:access_links`, and listing links uses `zoom_events:read:list_access_links`.

4. **Add exhibitors.** Creating one uses `zoom_events:write:exhibitor`, updating one for an event uses `zoom_events:update:exhibitor`, and deleting one uses `zoom_events:delete:exhibitor`. Three read scopes apply: `zoom_events:read:exhibitor` for a single exhibitor, `zoom_events:read:list_exhibitors` for the list, and `zoom_events:read:list_sponsor_tiers` for sponsor tiers.

An app whose only calls create an event, add co-editors, create an access link and create an exhibitor ends up with four base scopes:

```
zoom_events:write:event
zoom_events:write:coeditor
zoom_events:write:access_links
zoom_events:write:exhibitor
```